`/workspace` is the working directory of an agent's sandbox when self-hosted Claude Managed Agents runs on Kubernetes or Docker Compose. The working directory is the place where the agent keeps its files. No API serves that directory, which means the method for getting files in or out is determined by what runs your sandboxes: Kubernetes or Docker Compose, a worker that you start, or a container that you start for each session.